**Targeting one vault for an update**

To change a Managed Agents vault (a beta credential store that agents draw on during sessions), a developer puts the vault's unique identifier in the URL path rather than in the request body. That string fills the `vault_id` path parameter. The HTTP method for the change is POST, so the full Claude API route, named Update a Vault, is `POST /v1/vaults/{vault_id}`.